`crc_rooms:master` is the classic Zoom OAuth scope for viewing and managing a sub account's managed Cisco and Polycom rooms information. It belongs to the Conference Room Connector (CRC) group. Ten APIs are associated with it in the reference carried by the Zoom plugin's oauth skill in anthropics/knowledge-work-plugins: create, get, list, update and delete operations for managed rooms, and the same five operations for room templates.